**One-to-one DMs with Claude Tag**

A one-to-one direct message (DM) in Slack between `@Claude` and a user who has connected a Claude account runs on that individual's own claude.ai account. The Claude Tag session uses that person's personal connectors, unlike a channel session, where Claude acts with its own service accounts. This arrangement depends on the user having connected a Claude account. An organization Owner can turn off DMs for the whole organization.